The reliable knowledge cutoff is the date through which a Claude model's knowledge is most extensive and reliable. Claude Opus 5.6 and Claude Sonnet 5.6 have a reliable knowledge cutoff of October 2026. For Claude Fable 5.2 and Claude Haiku 5.5 the date is June 2026, four months earlier than the two 5.6 models.